Sometimes you want to run a few shell commands in Claude Code and ask one question about all the results. Out of the box, each command typed with the `!` prefix has its output added to the conversation, and Claude answers it. You can keep the output going into context while stopping those replies. In a user, project, local, or managed settings file, write `{"respondToBashCommands": false}`; the Boolean `respondToBashCommands` is otherwise `true`.